Suppose a progress view for a Claude Managed Agents (beta) session has to show when the advisor model's guidance reached the primary thread. Flipping the indicator when the `anthropic.advisor` thread reports `session.thread_status_idle` or `session.thread_status_terminated` can be premature, since delivery is not guaranteed to precede those two events. The signal to wait for is the one that carries the advice: `agent.thread_message_received` with `from_agent_name` set to `anthropic.advisor`.